To help a freight-routing agent through hard trade-offs, a developer wrote a custom "ask the expert" tool that forwards the agent's question to a second model and pastes the answer back. It works, but it is one more service to run.

Claude Managed Agents added a built-in version on August 7, 2026: the advisor. An advisor is a model that the session's primary thread can consult mid-turn for strategic guidance, so the routing agent can ask for direction without ending its turn. It is configured as an entry in the agent's multiagent roster with this type, and the entry names the `model` to consult:

```json
{"type": "advisor"}
```

One condition applies to the choice: the advisor must be at least as capable as the agent's own model. A weaker, cheaper model cannot fill the role.